**Keeping a backgrounded command off the hook's output streams**

A process started in the background with no redirect keeps writing to the stdout and stderr of the script that launched it. In Claude Code self-hosted environments (public beta, Team and Enterprise plans), that matters for the script that starts on-demand runners. Append `>> "$HOME/claude-runner.log" 2>&1` before the trailing `&`, choosing a file path that the account running the script can create:

```bash
your-background-command >> "$HOME/claude-runner.log" 2>&1 &
```

Replace `your-background-command` with whatever you background. The script in question is the `spawn-runner` hook, which the orchestrator runs for each spawn request.